**I heard the Small Business plugin always asks before it sends or pays anything, so I don't need to touch my settings. True?**

Only partly. The skills in the Claude for Small Business plugin do tell Claude to get your approval before it sends, posts or pays. But two other things also determine when Claude has to stop and ask: your permission settings and what you allow each tool to do. Some settings let Claude proceed without asking, and one of them may be your default.

For anything involving money or customers, check both the permission settings and the tool allowances, set Claude to ask you first, and read each action before approving it.